Company context, such as tools, teams and processes, is split unevenly across the two memory tiers that Claude uses in Anthropic's productivity plugin, published in the GitHub repository anthropics/knowledge-work-plugins. The working-memory file CLAUDE.md gets no more than a quick reference. The plugin's memory-management skill assigns the full record to the deeper storage directory, at `memory/context/company.md`.